**What a main agent needs before it can delegate**

For one agent to pass work to another in the Python Claude Agent SDK, it needs a tool for delegating, guidance on how to delegate, and someone to delegate to. The recipient is a markdown file placed in `.claude/agents/`, one per specialist. The guidance goes in the main agent's system prompt, or in its CLAUDE.md, the file of persistent instructions, when it should apply more generally. The tool is granted by including `"Agent"` (named `Task` before claude-agent-sdk 0.2) in `allowed_tools`. Those three pieces together enable subagents, as in the Claude Cookbook's chief of staff agent and its financial-analyst.